Dara runs a small pottery studio and keeps a paper tally of the glasses of water she drinks, which she forgets by noon. She wants the count on her phone's home screen, where she already looks all day. Claude for Android can build this as a custom widget. In a chat she writes, "Make me a home screen widget that tracks my water," and then adds the result to the home screen of her Android phone or tablet. If she prefers a starting point, she can pick a template under Settings > Widgets in the Claude app.

Custom widgets are in beta on the Pro, Max, and Ultra plans. They are a different thing from the Claude widget that starts a new chat. Dara has to ask in a regular chat, because an incognito chat can't make a widget.